**Decision Guide: Which Kind of Claude Tag Routine Fits the Work?**

A routine in Claude Tag is scheduled work that Claude performs in a channel without waiting for an @Claude mention. The first question is whether the work recurs. If you find yourself tagging Claude for the same task each week, or the work should happen continuously at times you choose, set it up as a routine. Then match the need to one of three types.

**You want a regular written picture of where things stand.** Choose a weekly or daily report. A status digest, a summary of decisions made, and a list of what is blocked or waiting all belong here. A weekly report built from the team's tools is a typical case.

**You want to hear about specific changes somewhere nobody is looking.** Choose continuous monitoring. Claude watches a channel or repository for the changes you specify and, on finding one, posts an alert or summary in the routine's own channel. This covers the channels and tools that the team has no time to check.

**You want open work examined for trouble.** Choose a regular check. Claude goes over what is pending, flags what is overdue or at risk, and brings up patterns that matter. A daily check can be told to post only when something needs attention.

One condition applies to every type: a routine works with the tools connected to the channel it lives in. Those connections are what let it compare sources, such as a tracker against the channel's conversation, and report only what someone has to act on. Before choosing a channel for a routine, consider which tools the work depends on.